Five effort levels are available to an adaptive thinking request in the Claude API: `low`, `medium`, `high`, `xhigh` and `max`. A Python developer who wants Claude Opus 5.6 to think at a chosen depth and return a summary of that thinking puts the level in `output_config.effort` and sends it along with `thinking` to `client.messages.create`.

```python
response = client.messages.create(
    model="claude-opus-5-6",
    max_tokens=16000,
    thinking={"type": "adaptive", "display": "summarized"},
    output_config={"effort": "low"},
    messages=[{"role": "user", "content": "What is 27 * 453?"}]
)
```